**Letting members view artifacts without authoring them**

An Enterprise organization may want some people to work with shared artifacts in Claude while others build them. People in the first group can still open what colleagues share, leave comments, and change the artifact's data as far as Contributor access allows. Creating, editing, publishing, and sharing stay unavailable to them. That split comes from the Artifacts capability in custom roles: leave it off in all of a member's roles for the limited experience, or grant it so that the member can create and publish artifacts from Claude Code and Cowork and share them inside the organization.